**A saved login tied to a disabled organization**

Signing in with a different account or contacting support are the two options when Claude Code's saved login belongs to an organization that has been disabled. Before choosing, use `/status` in a session to find out what credential Claude Code is sending, since it may be something else, like an `apiKeyHelper` key, that needs replacing. The error that calls for these steps reads `API Error: 400 ... This organization has been disabled.`